# How to Finish Long Turns with BetaAutoResumeMiddleware (Ruby)

A Claude response can end before the turn is done because it hit `max_tokens`, reached the server timeout or stopped with `pause_turn`. In the Anthropic Ruby SDK, the beta `BetaAutoResumeMiddleware` handles these cases by sending a further request that picks up where the response stopped, so a single call gives you the whole turn.

**Step 1: add the middleware to the client.**

```ruby
client = Anthropic::Client.new(middleware: [Anthropic::BetaAutoResumeMiddleware.new(max_resumes: 3)])
```

**Step 2: choose the limits.** `max_resumes` caps how many times one turn is resumed. `should_resume` is called each time to decide whether to continue. You can pass either one or both. When a turn reaches the limit, you receive it as it stands.

**Step 3: adjust single calls.** To apply different limits to one call, add a second instance through `request_options: {middleware: [...]}`. The instance added last is the one that applies. To switch resuming off for one call, pass `resumption: {type: :disabled}`.

**Step 4: review `max_tokens` and `timeout`.** Both apply to each individual request and not to the turn as a whole. The `timeout` is 10 minutes by default, unless the request is a stream that has started. A request that reaches `timeout` is not resumed, so set a higher value when you expect long turns.

**Step 5: read the usage.** The `usage` on the result is the total for the turn. The exception is a turn served by more than one model. In that case `usage` covers only the last model, and `usage.iterations` covers all of them.